**Q: A date turned up while I was running `/client-intake` in the legal-clinic plugin, and my partner may have logged it already. Am I right that `/deadlines` looks for duplicates?**

A: Yes. Before adding an entry, the `deadlines` skill in Anthropic's claude-for-legal legal-clinic plugin checks whether a deadline with the same case_id, type and due_date already exists. When all three match, it flags the new one as a likely duplicate and asks before adding it. As for the intake step, three other skills in the plugin, `/client-intake`, `/draft` and `/status`, are meant to hand off any deadline they surface to `/deadlines` with the fields pre-populated. The student then confirms the details and adds the entry.